Renaming and sorting scanned sheet music is the whole job of the Claude agent in an orchestra's library tool. Nothing in that job involves looking things up online, and the Rust developer wants the agent's abilities to match.

The agent toolset of Claude Managed Agents (beta) includes a web fetch tool and a web search tool, and both should stay off unless the job needs the web. Each has its own config type in the Rust SDK, so turning off both takes two `.add_config(...)` calls on the toolset:

```rust
use anthropic::types::beta::agents::{
    BetaManagedAgentsAgentToolset20260401Params,
    BetaManagedAgentsWebFetchToolConfigParams, BetaManagedAgentsWebSearchToolConfigParams,
};

let toolset = BetaManagedAgentsAgentToolset20260401Params::new()
    .add_config(BetaManagedAgentsWebFetchToolConfigParams::new().enabled(false))
    .add_config(BetaManagedAgentsWebSearchToolConfigParams::new().enabled(false));
```

The toolset is then attached to the agent's create params with `.add_tool(toolset)`. Should the librarians later want composer details researched online, that would be the time to turn the web tools on.